**Q: I'm writing the code that routes Claude's tool calls to my handlers. For the `text_editor_20250429` tool, which string should I match on, the version string or something else?**

Match on the tool's name, `"str_replace_based_edit_tool"`. In the beta Messages API (`POST /v1/messages`), the definition of this text editor version has two required fields:

```json
{
  "type": "text_editor_20250429",
  "name": "str_replace_based_edit_tool"
}
```

The `name` value is how the model calls the tool, and it is how the tool appears in `tool_use` blocks, the content blocks that carry the model's tool calls. The `type` value selects the version. If your routing was written for `text_editor_20250124`, update it, because that version has a different name, `"str_replace_editor"`.